**Q: How do I download what my Claude Managed Agents session produced?**

List the files scoped to the session, then fetch each one by ID. Listing is `GET /v1/files?scope_id=$SESSION_ID`, and downloading is `GET /v1/files/$FILE_ID/content`. In the curl commands below, from Anthropic's launch-your-agent skill, `$BASE` is `https://api.anthropic.com/v1` and `H` is an array of request headers that includes the API key and `anthropic-beta: managed-agents-2026-04-01`.

```bash
curl -sS "$BASE/files?scope_id=$SESSION_ID" "${H[@]}" | jq -r '.data[] | "\(.id) \(.filename)"'
curl -sS "$BASE/files/$FILE_ID/content" "${H[@]}" -o output.md
```

The `ant` command-line tool offers the same two steps:

```bash
ant beta:files list --scope-id "$SESSION_ID" --beta managed-agents-2026-04-01
ant files download --file-id "$FILE_ID" --output output.md
```

Wait until the session's `status` is `idle` before listing, because file IDs captured mid-run can change when the run settles.